Before a training session, Anil Ong, who onboards new staff at an air freight desk, needs an exact list of what his colleagues will get once an air cargo add-on is connected to Claude. He wants the real names for his handout.

The CargoAi listing in the Claude marketplace gives that list. It provides six tools:

```
track_shipment
search_rates
airline_contact
gha_information
subscribe_shipment
unsubscribe_shipment
```

Three of the names concern shipments: `track_shipment` and the pair `subscribe_shipment` and `unsubscribe_shipment`. The other three are `search_rates`, `airline_contact` and `gha_information`. The listing's description says that CargoAi lets users browse rates and track air cargo directly from Claude, and its tagline is "Instant air cargo rates, quotes & tracking". Anil can copy the six names as written from claude.com/marketplace/plugins/cargoai.